A developer who wants a CopilotKit chat interface on top of a Claude Managed Agent needs a path for messages going out and replies coming back. One working arrangement places an Express server in the middle: the Vite + React front end calls it, it forwards `user.message` events to a Managed Agents session, and the SSE stream with live previews that comes back reaches the browser as AG-UI protocol events. Anthropic publishes this design as a finance assistant chat app using CopilotKit's self-hosted runtime, in the anthropics/claude-quickstarts repository on GitHub under `managed-agents/copilot-kit-ag-ui`.